# Incident review: a clean plan, then a half-finished apply

**Setup.** An engineer wanted to rebuild an `anthropic_workspace` managed by the Anthropic Terraform provider and ran Terraform with `-replace`. The plan showed no errors. The apply failed partway, after destroying a resource that depended on the workspace.

**Cause.** The workspace had `deletion_protection` on. With that argument on, the provider returns an error rather than destroy or replace the resource. Nobody had written the argument, but its default is `true`, and the default also covers imported resources and those created by an earlier provider build. `anthropic_service_account`, `anthropic_federation_rule` and `anthropic_skill` are other examples of types that carry it; a type's Terraform Registry page shows whether it does.

**Why the plan gave no warning.** Protection normally acts at plan time. Running `terraform destroy`, deleting the resource block, or editing the configuration in a way that replaces the resource all produce a failed plan, with nothing destroyed. Forced replacements are the exception. Terraform never informs the provider that `-replace`, `replace_triggered_by` or a tainted resource is forcing one, so the refusal arrives during the apply, and dependent resources can be gone by then.

**Corrective procedure.** The setting that counts is the one recorded in state, so switching it off and destroying the resource can't share an apply.

1. Set the argument in the resource block and apply that change alone:

   ```hcl
   deletion_protection = false
   ```

2. Run the replacement as a second apply.

**A suggestion that was rejected.** One reviewer proposed deleting the block to get past the check. That doesn't work: in contrast to `lifecycle { prevent_destroy = true }`, this protection lives in state and outlasts the block.